**Q: Brand new to Rust here, and I want to try building an MCP server. How do I get Rust onto my computer and know it worked?**

On macOS or Linux, run the rustup install script:

```bash
curl --proto '=https' --tlsv1.2 -sSf https://sh.rustup.rs | sh
```

On Windows, download `rustup-init.exe` from https://rustup.rs/ and run it. Cargo comes with the Rust installation, so you don't install it separately. Afterwards, confirm that both tools respond:

```bash
rustc --version
cargo --version
```

Look at the number that `rustc --version` prints. The Rust SDK for the Model Context Protocol (MCP), the `rmcp` crate, requires Rust 1.88 or higher. With both commands working, the MCP weather tutorial continues by creating a project with `cargo new weather`.